`docker-compose.yml` and `.env` both need an edit when you pass an extra credential variable to self-hosted Claude Managed Agents on Docker Compose:

1. Add the variable's name to the `environment:` list of the `cma-server` service in `docker-compose.yml`.
2. Set its value in `.env`.
3. Run `docker compose up -d`, because a restart doesn't reread `.env`.

Don't set a variable for a setting that belongs in the settings file unless the documentation tells you to. If the file depends on that setting, `docker compose up` can fail and leave the server down.